**The entry stopped loading after turning on Windows sign-in**

Grace, a university systems administrator, enabled no-click sign-in for a research data server, and Claude Desktop stopped loading that server's entry. She had left the scope blank.

With **Auto-connect** (`oauth.autoConnect`, Claude Desktop 20.10192.0 or later, Windows only) on, a managed MCP server set to **Bring your own client** needs all of the following, or Claude Desktop doesn't load the entry:

- **Client ID**
- **Tenant ID**, a single **Authorization server** entry, or **Authorization URL** and **Token URL**
- **Scope**

The scope must include `openid` unless the sign-in flow is the OS identity broker. If the identity provider sends the user name or email address only with `profile` or `email`, that scope belongs there too. Grace's provider returns addresses only with `email`, so she includes both `openid` and `email` in **Scope**, separated by a space.